**Incident review: a stored Bundle target ID began returning `404`**

*Summary.* An internal job at a Claude Enterprise organization calls the beta Claude Tag API, which manages Claude Tag in Slack. One morning a request that had a Bundle ID and a Bundle target ID in its path returned `404`.

*Terms.* A Claude Tag Bundle has an ID starting with `capp_`, which fills `{bundle_id}` in paths. Attaching a Bundle yields a Bundle target, which names a channel or workspace, starts with `btgt_`, and fills `{target_id}`.

*What the status ruled out.* An `id` that isn't a valid identifier of its kind returns `400`. The `404` therefore didn't point to a malformed ID. Other calls from the same client succeeded, which excluded a missing beta header.

*Candidates examined.*

| Possible cause | Finding |
| --- | --- |
| The Bundle doesn't exist or belongs to another organization | Other requests with the same `capp_` ID worked |
| The target belongs to another Bundle | The stored pairing was correct |
| The target was detached | Nobody had detached it |
| The target names a channel or workspace no longer set up in Claude Tag | Confirmed |

The Bundle was checked first because a well-formed request with an unknown Bundle gets this `404` even when it has other errors, which would hide them.

*Follow-up.* The job also stores Bundle credential IDs (`apc_`, `{credential_id}` in paths) and domain entry IDs (`apr_`, `{domain_id}` in paths). A valid ID of either kind returns `404` when the Bundle in the path doesn't hold it, so the job now logs the `capp_` ID beside every such failure.